Matter intake, in the litigation-legal plugin of Anthropic's claude-for-legal repository, does three jobs. It runs the conflicts check, it sets up the `matter.md` and `history.md` files, and it writes the row in `_log.yaml` that the brief-section-drafter skill reads. According to that skill, skipping intake produces work in an unmanaged location and bypasses the firm's conflicts discipline, so Claude is told not to proceed on a matter that has not been intaken.